A bike-sharing operator's platform lead wants a hard ceiling before she approves automated reviews of her agents' sessions. Her team runs self-hosted Claude Managed Agents, and she has started drafting a cron job that would watch costs and switch the reviews off past some threshold.

Risk detection, the feature that reviews sessions in self-hosted Claude Managed Agents, already has a ceiling of this kind. Its checks stop at a daily spend limit of $2,000 USD. The amount is measured at list prices, while the actual bill for the Claude Haiku 5.5 calls behind each review comes from the server's inference provider. If $2,000 a day is an acceptable worst case, the cron job is unnecessary. If she wants spend to run lower, an administrator can select fewer agents to review.